**Q: My breakout room call in the Zoom Windows Meeting SDK reports error code 0. Zero means success, so I'm fine, right?**

No. Among the breakout room (BO) error codes, 0 is `BOControllerError_NULL_POINTER`: the BO controller is null and the SDK is not initialized. The partner-built Zoom plugin's troubleshooting guide (anthropics/knowledge-work-plugins, SDK v6.7.2.26830) lists the remaining codes as:

- 1 `BOControllerError_WRONG_CURRENT_STATUS`: incorrect current status
- 2 `BOControllerError_TOKEN_NOT_READY`: token is not ready
- 3 `BOControllerError_NO_PRIVILEGE`: no privilege
- 4 `BOControllerError_BO_LIST_IS_UPLOADING`: BO list is uploading
- 5 `BOControllerError_UPLOAD_FAIL`: BO list upload failed
- 6 `BOControllerError_NO_ONE_HAS_BEEN_ASSIGNED`: no user assigned to a BO
- 100 `BOControllerError_UNKNOWN`: unknown error